**Browser pane and Terminal pane tools bypass a launcher's sandbox**

An organization that sandboxes Code sessions on macOS through its own launcher doesn't thereby confine every tool Claude has, because Claude Desktop on 3P executes certain tools directly. Among them are the Terminal pane's tools and the development server behind the Browser pane. To switch these off, an administrator puts `mcp__terminal` and `mcp__Claude_Browser__preview_start` in the `disabledBuiltinTools` setting.